Refreshing the browser and signing in again haven't helped a developer at a tile importer: the safeguards option for the internal customs-code helper's workspace still can't be chosen.

On Claude Models on Google Cloud (Anthropic managed), an unselectable **Enterprise Frontier Safeguards** card (EFS, in beta) points first to the bucket. Check whether it passed **Test setup**. If it did pass and the card remains unavailable in the Claude Console, contact the Anthropic account team.

This check applies to any organization whose card can't be selected on the Data retention page. One group has an extra rule at the earlier stage, on the Workspaces page: an organization with a Legacy Zero Data Retention (ZDR) arrangement that can't select the card during creation should not create the workspace, and should make the same bucket check instead.